**Style rules for authors adding instructions to a Claude system prompt**

These rules suit teams that track per-case cost on an eval of a Claude API app. The findings behind them come from representative benchmark evals, so confirm them on your own eval.

**Rule 1: Ask what an instruction makes Claude do before asking how long it is.** Measured cost tracks the actions a prompt sets off, such as tool rounds, and not its word count. When a prompt needs to get cheaper, hunt first for phrasing that causes redundant work, and shorten the prose afterward.

**Rule 2: Treat general appeals to diligence as expensive.** Two of them have a measured mechanism. "Verify twice" led to the same lookups being repeated and to conclusions being deliberated again. "Be maximally thorough" led to tool calls that the task had no need for.

**Rule 3: Bill each standing directive for its own tokens.** A standing directive is text sent with every request. Its net saving equals the cost removed by the behavior it changes, less the cost of carrying its tokens. Price those tokens at the real cache-adjusted rate, meaning the rate that accounts for input served from the prompt cache. Keep the directive as a cost measure only if the result is positive.

**Rule 4: Declare brevity caps as tradeoffs.** A brevity cap limits how long replies may be, and shorter replies are where its saving comes from. Reply quality is therefore at stake. An author who proposes a cap states the change in median reply length beside the cost saving, so the product's owner can weigh both.